# Briefing: Legacy and Deprecated Organization Endpoints in the Claude API

Anthropic's reference for the Claude API's beta Organization endpoints attaches a Legacy label to several reports and a Deprecated label to everything about tunnels. Teams that audit an integration can check their calls against the groups below.

**Legacy reports.** `GET /v1/organizations/usage_report/messages` reports Messages API usage for the organization in time buckets. `GET /v1/organizations/cost_report` reports Claude API costs in USD in daily buckets. Both are Legacy.

**Legacy analytics.** Four endpoints under `/v1/organizations/analytics/` share the label, and each one spans a date range:

- `usage_report` gives token usage over time.
- `user_usage_report` gives token usage for each user.
- `cost_report` gives cost in USD over time.
- `user_cost_report` gives cost in USD for each user.

The name `cost_report` therefore appears twice, once directly under `/v1/organizations/` and once under `analytics/`, and both endpoints are Legacy.

**Deprecated tunnels.** All five tunnel endpoints are Deprecated. Two of them read data: List Tunnels (`GET /v1/organizations/tunnels`) and Get Tunnel (`GET /v1/organizations/tunnels/{tunnel_id}`). The other three are `POST` calls that add `/archive`, `/reveal_token` or `/rotate_token` to `/v1/organizations/tunnels/{tunnel_id}`.

**Deprecated tunnel certificates.** The four certificate endpoints have the same status. At `/v1/organizations/tunnels/{tunnel_id}/certificates`, a `POST` creates a certificate and a `GET` lists them. Appending `/{certificate_id}` to that path retrieves a single certificate with `GET`, and appending `/{certificate_id}/archive` archives one with `POST`.

In total, this briefing covers six Legacy endpoints and nine Deprecated ones.